A 650-character directive shows how a correct prediction can fail to save money. Added to the prompt of a Claude app in one measured case, it produced exactly the behavior change that had been predicted. Cost nevertheless only tied. The directive was sent with every request, and its per-request token mass, the tokens that it added, canceled the saving. Behavior change alone is not evidence of a cost win.